Each quarter, an elevator-maintenance company runs a loop that sends years of service logs, building by building, to Claude Fable 5.2 for a failure analysis. Nobody watches the results arrive, and the bill is the main complaint.

The Batch API suits this work, because batch requests to Claude Fable 5.2 get a 50% discount on input and on output. The base prices of $8 and $40 per million tokens become $4 and $20.

Suppose the quarterly run uses 50 million input tokens and 5 million output tokens. At base prices that is $400 plus $200, or $600. Submitted through the Batch API, the same volume is $200 plus $100, or $300. The change is to send the per-building requests for `claude-fable-5-2` as a batch in place of the one-at-a-time loop.